A Go application calling the Claude API may need to send a parameter that is undocumented and therefore has no typed field. Where that parameter travels decides which request option of the Anthropic Go SDK applies. If it belongs in the URL's query string, the right function is `option.WithQuery()`. If it belongs inside the JSON body, use `option.WithJSONSet()`, as this call with made-up `Foo` types shows:

```go
client.Foo.New(context.Background(), params, option.WithJSONSet("data.last_name", "Doe"))
```